**Get Google-Managed Project Data Controls (Claude API)**

Get Google-Managed Project Data Controls is a beta Organization endpoint in the Claude API. It gets a Google Cloud project's encryption keys and storage buckets for Claude on Google Cloud's Agent Platform, along with each region's status.

```
GET /v1/organizations/providers/google/projects/{project_number}/data_controls
```

The Google Cloud project is identified in the path by `project_number`.